A cardiology data analyst tried pulling variables from a single echo report last week and now has thirty. He asks whether the larger job needs a different procedure.

It does not. The clinical-note-extract skill in the healthcare plugin of Anthropic's anthropics/healthcare repository follows the same four steps for one note or many:

```
1  Define schema   — references/01-define-schema.md
2  Extract         — workflows/extract-batch.js (one isolated worker per note)
3  Validate        — span check + run each field's `check`
4  Report          — references/03-review.md
```

First the request becomes a schema of fields. Then each note goes to its own isolated worker. Validation confirms that each cited span, the quoted note text behind a value, really appears in the note, and it runs the `check` attached to each field. The report comes last. For the analyst, thirty reports simply mean thirty workers in the second step.